Enterprise Frontier Safeguards (EFS) does not accept customer-supplied classifiers. In this beta Zero Data Retention offering for Claude, traffic is checked by Anthropic's automated safety monitoring, the systems that look for patterns of misuse across many requests. Your organization provides the storage and the people who review Safety Cases, but it has no way to add a classifier of its own to EFS.